An estimate built on roughly 3.5 English characters per token (the smallest unit of a language model) fits earlier Claude models only. The same passage comes out to approximately 30 percent more tokens on Claude Mythos Preview and on Claude 4.7 and later models, so that rule of thumb would undercount there. The difference comes from the newer tokenizer that these models use.